Working alongside two named counterparts, freee-mcp and freee-sign-mcp, is the stated role of the skill that ships in freee's official plugin for Claude. That skill is called freee-api-skill. It is the item shown under "What's included" on the freee plugin's page in the claude.com marketplace, where its description is written in Japanese.